A managing director reviewing a two-page company profile notices that the business-unit revenue table has no total line at the bottom. He asks whether someone forgot it.

The gap may be deliberate. The tear-sheet skill in the partner-built S&P Global plugin (anthropics/financial-services on GitHub) has Claude run arithmetic checks, and three of them test whether displayed figures agree with each other:

- **Segment totals:** revenue by segment must sum to total revenue within rounding tolerance. If it doesn't, Claude omits the total row rather than publishing inconsistent math.
- **Percentage columns:** any "% of Total" column must sum to about 100%.
- **Valuation cross-check:** when both EV (enterprise value) and EV/Revenue are shown, EV divided by Revenue must approximately equal the stated multiple.

These checks run in Step 3b, the calculation pass that comes before the Word document is generated.